**`enableArtifact` and `disableArtifact`**

`enableArtifact` and `disableArtifact` control whether the Artifact tool is available in Claude Code. Setting `enableArtifact` to `false`, or `disableArtifact` to `true`, is honored from any scope. That holds even when a managed source, meaning settings deployed by your organization, sets `enableArtifact` to `true`. While one of those off values is set, nothing turns the Artifact tool back on. This exception to managed precedence requires Claude Code v2.1.242 or later.

```json
{
  "enableArtifact": false
}
```